Enterprise Frontier Safeguards (EFS) for your customers, now in beta, suits a company that serves Claude to others in three situations. The first is customers who want models that require 30-day data retention. The second is customers who want to pick who holds their safety data. The third is customers who want the findings of safety monitoring reviewed by your team or by their own, rather than by Anthropic's.